An agronomist, Ingrid, has just read a news item about soil testing and wants to share it on LinkedIn with her own take. In the past, readers have mistaken her interpretation for something the reporter wrote, and once she posted a wrong link. The LinkedIn Posts Skills - Automations.app plugin on the Claude marketplace offers `linkedin-link-commentary-post`, which speaks to both problems. Its listing states that the skill drafts LinkedIn commentary on a real article, resource or news item. In doing so it distinguishes the facts of the linked piece from the author's analysis, so the reporter's findings and Ingrid's reading of them stay separate. The description also includes verifying the destination, the place the link leads, which is where her earlier post went wrong.